**Pointing a local MCP server at a program in the plugin's directory**

A plugin deployed to Claude Desktop on 3P through the system-wide `org-plugins/` directory may need to run a local MCP server. The program is given in `.mcp.json` under `command`, optionally with `args` and `env`, as an absolute path or as a name found on `PATH`. Entries that refer to `${user_config.<key>}` get skipped, so that placeholder doesn't belong in a local entry. To write a path that begins at the plugin's own directory under `org-plugins/`, use `${CLAUDE_PLUGIN_ROOT}`.